Two applications can enable the same Claude API feature and see very different timing results. One sends a lengthy prompt, most of it cached, and may see its wait shrink considerably. The other sends a brief prompt, may pay much less, and still may record no detectable speedup. Both outcomes fit how prompt caching behaves: time saved grows with the amount of the prompt that is cached. The second team should stop treating caching as a speed improvement and judge it by the money it saves.